**`cwd`, `cli_path`, `settings` and `extra_args` (Python Agent SDK)**

Four fields of `ClaudeAgentOptions` in the Claude Agent SDK for Python concern the underlying Claude Code CLI:

- `cwd` sets the current working directory.
- `cli_path` sets a custom path to the Claude Code CLI executable.
- `settings` takes a path to a settings file or an inline JSON string.
- `extra_args`, typed `dict[str, str | None]`, passes additional arguments directly to the CLI.

The first three default to `None`, and `extra_args` defaults to `{}`.

```python
from claude_agent_sdk import ClaudeAgentOptions

options = ClaudeAgentOptions(cwd="/work/project", settings="agent-settings.json")
```